Reading a `<system_warning>` update from context awareness is straightforward. The Claude API gives this tag to Claude Sonnet 4.5 and Claude Haiku 4.5, the only models with the feature, after each tool call:

```xml
<system_warning>Token usage: 35000/200000; 165000 remaining</system_warning>
```

Here 35000 is the count of tokens used, 200000 is the total context window, and 165000 is what is left. The API injects the tag on its own, so you never send it. Claude Sonnet 4.5 is retired on Anthropic-operated platforms.